**Q: Participants can always withdraw their stored samples at any time, even years later. That's what the clinical-trial-protocol skill's template says, isn't it?**

The example wording is narrower than that. In Section 10.1.4 of the FDA/NIH template `FDA-Clinical-Protocol-Template.md`, from the anthropics/healthcare repository, a participant can choose during the conduct of the study to withdraw consent to have biological specimens stored for future research. The next sentence adds a limit: "However, withdrawal of consent with regard to biosample storage may not be possible after the study is completed." Withdrawal is thus stated as available while the study is running and as uncertain once it ends. This passage is example text, provided as a guide for the protocol writer to customize as needed.